Three tickets land on the cloud team of a dog-walking marketplace, each about a refused request to the Amazon S3 bucket that it holds for Claude's Enterprise Frontier Safeguards (EFS). The bucket policy denies `s3:*` on the bucket and its objects in three cases, and each ticket matches one.

The first caller connected without TLS, so `aws:SecureTransport` was `"false"` and `RequireTls` applied. The second was a role named `anthropic-efs-backup`. `OnlyThisStacksAnthropicRoles` refuses every `anthropic-efs-*` role except `anthropic-efs-${RoleDigest}-*` roles in the bucket's own AWS account. The third role sat under an IAM path and matched `role/*/anthropic-efs-*`, which `NoAnthropicRoleUnderAPath` refuses.

The fixes belong on the caller's side, because the policy must not be edited after deployment. Connect over TLS, and keep `anthropic-efs-` out of the name and path of any company role that needs the bucket, including the role that deploys the template.